Leif has just inherited a set of cloud apps from a contractor who left no notes. His first goal is to look around: what is running, which files and templates are involved, what it costs, and why one app misbehaves. He would also like a copy of the setup.

The Control Plane plugin for Claude lists tools for inspecting, diagnosing, and exporting, among them:

```
diagnose_workload
export_terraform
browse_templates
get_installed_template
get_pricing
get_resource
get_app_files
get_repository_files
get_image_build
get_command
get_cpln_skill
```

Eight of these eleven names begin with `get_`. For the misbehaving app, `diagnose_workload` matches the listing's statement that failures are diagnosed from logs, events, metrics, and traces. For the copy, `export_terraform` matches exporting a setup to Terraform, and `browse_templates` corresponds to the Template Catalog, from which services can be installed.